**Plugin versions in the Claude API**

The organization endpoints of the Claude API let a Plugin have several versions and gather them under one path, `/v1/organizations/plugins/{plugin_id}/versions`, where `{plugin_id}` identifies the Plugin. The HTTP method sent to that path decides whether a version is added or the existing ones are listed.

A `POST` to the path is the Create Plugin Version operation. The caller uploads the files of the new version, and the API adds that version to the Plugin. The operation applies to organization-owned Plugins.

```
POST /v1/organizations/plugins/{plugin_id}/versions
```

Creating a version normally has a second effect. The served version of a Plugin is the one the organization's members get, and a newly created version takes over that role. The exception is a Plugin whose served version has been pinned. For such a Plugin the upload still adds the new version, but that version does not become the one served to members.

A `GET` to the same path is List Plugin Versions, which returns the Plugin's versions with the newest first.

```
GET /v1/organizations/plugins/{plugin_id}/versions
```

Adding a `{version}` segment narrows the request to a single version. This operation, Get Plugin Version, can retrieve either a particular version by its ID or the Plugin's newest version.

```
GET /v1/organizations/plugins/{plugin_id}/versions/{version}
```

"Newest" and "served" are therefore separate ideas. The list order and Get Plugin Version's second option both refer to the newest version. After an upload to a Plugin whose served version is pinned, the version at the top of the list is not the one that members are served.